**No earlier published version to look for**

Searching for a published chart 3 version older than `3.0.0`, or for an earlier published release of the reference Docker Compose file, will turn up nothing for Claude Enterprise MCP tunnels. Neither had a published release before December 15, 2026. That day brought the first publication of both, in the tunnel stack release numbered 3.0.0.